**Question:** For the web search tool in the Claude Messages API, I plan to send a list of sites I trust plus a second list of sites to ban, both in one tool entry. Will that work?

**Answer:** It won't, because on `web_search_20250305` the fields `allowed_domains` and `blocked_domains` cannot be used together. Pick the one that suits your case. With `allowed_domains`, only the listed domains are included in results. With `blocked_domains`, the listed domains never appear in results. Each is an optional array of strings. Since an allow list already excludes everything outside it, your trusted list alone covers both goals as long as the banned sites aren't on it:

```json
{
  "type": "web_search_20250305",
  "name": "web_search",
  "allowed_domains": ["example.com", "example.org"]
}
```